Eight code hosting names can become reachable from a `limited` Claude Managed Agents (beta) cloud sandbox without being typed into `allowed_hosts`: `gitlab.com`, `bitbucket.org`, `github.com`, `api.github.com`, `codeload.github.com`, `raw.githubusercontent.com`, `objects.githubusercontent.com` and `release-assets.githubusercontent.com`. They arrive together with the public package registries when `allow_package_managers` is `true`. The same switch is `AllowPackageManagers` in C# and Go and `allowPackageManagers` in Java and PHP. A developer who only wanted registry access therefore also opens these hosts, and a successful prompt injection from untrusted input could use any of them to copy files out of the sandbox.